**I always assumed Claude can't cite a document that my own code hands back as a tool result. Still true?**

That assumption has been out of date since September 3, 2025. On that date, the Claude Platform launched support for citable documents in client-side tool results. A client-side tool is one that your application runs itself, sending the output back to Claude as the tool result. With that launch, a document returned in such a result could be made citable.

So if your tool retrieves, say, a product manual from your own storage and returns it to Claude, that document can serve as a source for citations. Anthropic's guide to handling tool calls covers the details of returning these results.